**Odd thing in our self-hosted Claude Managed Agents console: I get the whole list of environments, but the agents list has only mine. Bug?**

That is the intended behavior for the `developer` and `user` roles. Both roles see every environment on the server. For agents, sessions, vaults, memory stores, and skills, the view narrows to what you created under your own sign-in. Administrators are the exception and see everything on the server.

Switching from the browser to code won't widen the view, since your role determines what you see in the API in the same way. To look at a teammate's agent, you would need the visibility of an administrator.